Next quarter's plan for a veterinary clinic's appointment-notes assistant includes one line: "get onto the October 2026 edition of Claude's interface." The developer assigned to it works in Python and wants to know what to change.

That edition is Claude API version `2026-10-21`, and the change happens in the dependency list. With the Anthropic Python SDK (the `anthropic` package), requests use the API version that was current when the SDK's major version was released. Release 2.0.0 is the first to use `2026-10-21`, so the clinic's assistant adopts it by upgrading the package to major version 2:

```bash
pip install "anthropic==2.0.0"
```

Anthropic's guide "Migrating to API version 2026-10-21" explains how to carry out the upgrade. Afterward, `print(anthropic.__version__)` confirms that the running program has loaded the new release.